Priya builds a support agent for a small software company, and she wants it to keep documents somewhere and find them again by meaning rather than by exact keyword. She would rather not write all of the storage and lookup code by hand.

GoodMem, a plugin listed in the Claude plugin marketplace, addresses this need. It provides memory infrastructure for AI agents, which means storage, retrieval and semantic search over vector embeddings, the numeric representations of text that make search by meaning possible. The plugin comes with a Python SDK and a set of MCP tools, and these manage three kinds of object via natural language: embedders, which produce the vectors; spaces, which hold stored content; and the memories themselves. Priya can describe what she wants stored or found, and the work is carried out through those tools.